Survey responses from several departments of a university are merged into one batch for sentiment labeling on the Claude API. The batch is rejected, and an analyst starts opening the department files one by one to find the culprit.

The 400 `invalid_request_error` already identifies it:

```text
requests[{index}] (custom_id='{custom_id}'): The `fallbacks` parameter is not supported for batch requests.
```

Two identifiers appear in the message. `{index}` is the position of the request within the batch, and `{custom_id}` is that request's `custom_id`. Either one leads to the request that set `fallbacks`, the field of server-side fallback, a beta feature that retries refused requests on another model and isn't supported in batches.

The analyst removes the field from that request. Because a request with `fallbacks` gets the full batch rejected, the analyst also confirms that no other request in the merged batch sets it before resubmitting.